Only the model can see the countdown of a task budget, the advisory token total offered in beta on the Claude API (header `task-budgets-2026-03-13`). Responses carry no remaining-budget field, `usage` holds no `task_budget` information, and the SDK offers no accessor for the value. Client-side tracking has two forms. A developer can add up token usage over all the requests in the agentic loop, or can pass their own figure forward in the `remaining` field when carrying a budget across compaction.